Two lines in a fitness chain's log need different handling. While taking closed gyms' Slack channels out of Claude's reach, the job recorded `400` with `slack_channel_enabled` for `#gym-riverside` and `503` for `#gym-uptown`. It retries both forever.

Neither request removed anything. In the Claude Tag API, a beta open only to Claude Enterprise organizations, removing a channel from Claude Tag usually needs Claude off.

`slack_channel_enabled` means that Claude is on, through the channel's own setting or through one that it inherits. The fix is to turn Claude off on the channel itself, not on its workspace, and then send the removal again.

The `503` means that the API couldn't read the settings that it needs to check whether Claude is on. Sending the same request again is the correct action there. The job should retry on `503` and change the channel's setting first on `slack_channel_enabled`.